Mapping each version ID of a Claude Enterprise plugin to its manifest version takes one loop in Python, even when the history spans several pages. The Anthropic Python SDK fetches additional pages from the Plugins API during iteration, so passing `limit=50` does not stop the loop after 50 items. With an Enterprise Admin API key that has `read:plugins`, use `client.organization.plugins.versions.list`:

```python
client = anthropic.Anthropic()

versions = client.organization.plugins.versions.list(
    "plugin_01Hq3vX8kZcN2mB7pR4tY9wL", limit=50
)

manifest_by_id = {}
for version in versions:
    manifest_by_id[version.id] = version.manifest_version
```